**What fields go in an MCP server declaration for Managed Agents? I can't find where the auth header belongs.**

It doesn't belong in the declaration. In Claude Managed Agents, an agent declares an MCP server through the `mcp_servers` parameter of `client.beta.agents.create` (Anthropic Python SDK, beta), with a `type`, a `name` and a `url`:

```python
agent = client.beta.agents.create(
    name="MCP Agent",
    model="claude-opus-5-6",
    mcp_servers=[
        {"type": "url", "name": "my-tools", "url": "https://my-mcp-server.example.com/sse"},
    ],
    tools=[{"type": "mcp_toolset", "mcp_server_name": "my-tools"}],
)
```

The entry carries no authentication because MCP credentials go in a vault, which holds credentials for MCP server URLs. A session attaches the vault with `vault_ids` when it is created. Create the agent once during setup and reuse its ID, keeping this call out of the request path.